# Comparison: MCP server, custom tool or skill in Claude Managed Agents

Claude Managed Agents runs an agent that a developer defines through an agent config, and each run is called a session. Three kinds of addition extend what the agent can do, and each one fits a different sentence in the job description.

| The job description says | Addition | What the developer supplies |
|---|---|---|
| "It posts to Slack" or names GitHub or Linear | MCP server | A credential, collected at session setup |
| "Our own app has to answer this call" | Custom tool | Name, description, input schema and handler code in the app |
| "It delivers a spreadsheet, document, deck or PDF" | Prebuilt skill | The choice among `xlsx`, `docx`, `pptx` and `pdf` |

**MCP servers.** A third-party service named in the job points to an MCP server. Every such server implies a credential, and it helps to note it during design. Linear MCP, for instance, means a Linear API token is needed at kickoff.

**Custom tools.** The definition has three parts: a name, a description and an input schema. The code that handles the calls belongs to the developer's application. A custom tool fits only when that application must be the one to respond, so it is not the suggested route to a service such as GitHub.

**Skills.** The four prebuilt skills suit jobs whose output is one of those file types. A team's own skill is referenced by its `skill_id`. One session holds at most 500 skills, and prebuilt and custom skills count toward that single total.

An agent that reads Linear issues, asks the developer's app for shipping estimates and produces a slide deck would use all three: Linear MCP, one custom tool and `pptx`.